Developers and architects who are done experimenting with a Claude-powered agent and are ready to run it in production on Azure are the people one on-demand session on claude.com was made for. That session pairs a speaker from Anthropic's Applied AI group, Caroline Matthews, with Keiji Kanazawa, a Principal PM at Microsoft. Its title is "Claude in Microsoft Foundry: Building agents for production".